Samir, who runs a two-van plumbing firm, is hiring an apprentice. The e-signature site could not be reached, and the backup email could not be drafted either. He wonders whether the hiring work has been left unfinished.

For this case, the job-post-builder skill in Anthropic's Small Business plugin has a final instruction. Its Phase 6 has two paths for an offer letter: a browser flow that saves a draft envelope in DocuSign, and a fallback email drafted through the connected mail connector (Gmail or Microsoft 365). If neither path works, the skill treats the `.docx` on disk as a complete outcome.

Claude is told to say that the routing did not happen and to hand over the file. Samir receives the `[Role]-Offer-Letter.docx` created in Phase 5, along with that plain statement about the routing.